**Defining a command in a Claude Code plugin**

To define a command, a plugin author creates a markdown file under `commands/`, states the command's name and description at the top, and writes the instructions below in ordinary markdown. The name and description go in frontmatter, meaning fields enclosed by `---` lines:

```markdown
---
name: hello
description: Prints a friendly greeting message
---
```

These values come from the sample in `minimal-plugin.md`, an example in the plugin-structure skill of Anthropic's plugin-dev plugin, where the command file is `commands/hello.md`.